A pilot group at an insurance company has been using Claude in Office from a manually loaded file, and the project manager now wants to move them to the version in the store. She worries that the switch will wipe out their conversations.

It will not. The README of the claude-for-msft-365-install plugin, in Anthropic's anthropics/financial-services repository, states: "Changing the add-in does not move or delete the data." The reason is how the Claude Office add-in's storage is keyed. It is keyed by the origin the add-in is served from, not by add-in ID. Replacing the manifest (the add-in's XML file), reinstalling, or moving between a sideloaded manifest and the store listing all leave the data in place. The moments that call for an export are a machine rebuild and clearing the Office add-in cache.